# Design note: where our context lives in Claude Code

**Decision.** Our team keeps lasting project knowledge in `CLAUDE.md` and treats each Claude Code conversation as disposable. `CLAUDE.md` is the markdown file that Claude reads automatically when a session starts in the project directory.

**Why conversations stay short.** Noise builds up over a long session. We hold to one task per conversation and run `/clear` at each change of task, for example between "fix the login bug" and "refactor the billing module."

**Why clearing is safe for project knowledge.** `/clear` gives a fresh start and keeps project memory. Our commands, conventions and constraints are carried forward by `CLAUDE.md`, so we do not rely on chat history to preserve them.

**How the file gets started.** In a repository that has none, someone runs:

```text
/init
```

Claude generates a starting `CLAUDE.md` from what it finds in the codebase. That person reviews the draft, removes whatever is inaccurate and commits the file to git at the repository root so that the whole team has it.

**How the file grows.** A rule that comes up in the middle of a session and should apply to later tasks goes into the file before the next `/clear`. There are two ways to add it on the spot. One is to open `/memory` and edit the file there. The other is to ask Claude to "remember" it:

```text
Remember that all API routes need auth middleware.
```

Claude then appends the rule to the right `CLAUDE.md`.

**Constraint.** We keep the file under roughly 200 lines, because every line is loaded into context on every request.